**Ctrl+G external editor in Claude Code 2.1.286**

Ctrl+G opens the Claude Code prompt in an external editor, and version 2.1.286 (September 30, 2026) improved where that editor starts. It opened on the line where your cursor sat in the prompt. The improvement came with a condition: it applied to editors that take a line number.